**Review checklist: a Unity client built on the Zoom Video SDK**

This checklist applies the Unity design guidance from the Zoom Plugin, a partner-built Claude plugin in the anthropics/knowledge-work-plugins repository on GitHub that helps plan, build and debug Zoom integrations. Its Video SDK Unity reference organizes a project around a Session Manager Script, which receives calls from the Unity scene and UI and sends updates back to the scene. A reviewer can compare a project with that design by asking four questions.

**Does the scene talk to a Session Manager?** In the plugin's architecture, the scene and UI call into the Session Manager Script, and scene updates come from it.

**Where are the wrapper calls made?** The Zoom Video SDK Unity Wrapper is the layer that Unity code calls to use the SDK. The plugin recommends keeping every call to it behind one Session Manager abstraction. A UI script that calls the wrapper by itself departs from that recommendation.

**What happens when the SDK fires a callback?** The recommended handling is to convert Zoom Video SDK callbacks into explicit Unity state updates. The reviewer should be able to point to the state update that each handled callback produces.

**Which component handles credentials?** The plugin advises against direct credential logic in the Unity client. Its architecture has the Session Manager call a Token API, and that API depends on a server-side JWT signer, the server component that signs JSON Web Tokens. Signing code found inside the Unity project conflicts with the guidance, since the architecture assigns that work to the signer behind the Token API.